Once a multi-agent system has been scored unchanged, the person in charge has to hear what was measured, what is proposed and what they must decide. Those three things arrive in one message under the headings Found, Recommend and Need, laid out as the skill's `SKILL.md` specifies. This message is the check-in that ends the Baseline step, the first step of the skill in anthropics/single-agent-loop-kit, a reference implementation for moving a router and its specialist subagents toward one agent loop.